On a gusty morning, a flight instructor has to decide whether a student's lesson to a neighbouring airfield should go ahead. A general forecast is not enough, because the question is how much of the wind will blow across the runway they would use. The Airfield Directory plugin, listed in the Claude marketplace, addresses this with live METAR/TAF weather, the coded aviation weather reports and forecasts. Its listing says the weather comes with runway-specific crosswind analysis, so the wind is assessed against individual runways, and with hazard decoding. The instructor can also look at conditions directly, since Airfield Directory lets users view live airfield webcams. Two of the plugin's tools carry matching names: `airfield_weather_get` and `airfield_webcam_image`.